**I added the compaction beta flag to my Claude request. Is that everything, or is there a parameter as well?**

A parameter goes with it. Compaction, the Claude API beta feature that summarizes earlier context on the server, is requested as an edit inside `context_management`, and that edit is sent together with the flag. In the TypeScript SDK:

```typescript
const response = await client.beta.messages.create({
  betas: ["compact-2026-01-12"],
  model: "claude-opus-5-6",
  max_tokens: 16000,
  messages,
  context_management: {
    edits: [{ type: "compact_20260112" }],
  },
});
```

Here `messages` is your conversation history. Copy the two strings carefully, since they are spelled differently: the beta flag `compact-2026-01-12` has hyphens, and the edit type `compact_20260112` has an underscore. Supported models are Fable / Mythos 5/5.1/5.2, Opus 4.6+ and Sonnet 4.6+.